**Billing from a sandboxed agent**

An agent running in a sandbox is an example of code outside your full control that calls Claude on a customer's behalf. Under the Linked billing beta, such code bills with the customer's own access token. The same method applies if you prefer that each billed request carry the customer's token. Either case calls for refresh tokens, so enable **Offline access** on your OAuth app in the Claude Console. A back end that relies solely on the operator service account's credential keeps **Offline access** off.